**Q: Where do the current-month and forecast numbers in the Zoom plugin's `getUsageDashboard()` example come from?**

In the Zoom plugin's Minutes Calculation for Billing guide, `getUsageDashboard()` first loads this month's Video SDK usage with `calculateMonthlyUsage(year, month)`. It reports the period, total sessions and total participant-minutes (each participant's session time, summed), plus a cost from `estimateMonthlyCost()`. For the forecast it passes the participant-minute total, the day of the month and the month's length to `projectMonthlyUsage`:

```javascript
const usage = await calculateMonthlyUsage(year, month);

const projection = projectMonthlyUsage(
  usage.totalParticipantMinutes,
  dayOfMonth,
  daysInMonth
);
```

The dashboard's `projection` part then carries `projectedMinutes`, `projectedCost` and `dailyAverage`. Both cost figures rest on pricing tiers that the guide marks as an example, with a note to check current Zoom pricing.